**How to Run a Claude Prompt Eval Over a Dataset in Python**

These steps follow the evaluation pipeline from the Claude Academy course "Claude with Amazon Bedrock". They assume two things already exist: a file named `dataset.json` that holds the test cases, and a function `run_test_case` that sends one test case to Claude and returns a dictionary with `output`, `test_case` and `score`.

**1. Define the orchestrator.** The function `run_eval` visits every test case, passes it to `run_test_case`, and gathers everything into one list.

```python
def run_eval(dataset):
    results = []
    for test_case in dataset:
        result = run_test_case(test_case)
        results.append(result)
    return results
```

**2. Load the test cases and start the run.** Open the JSON file, parse it, and hand the result to `run_eval`.

```python
import json

with open("dataset.json", "r") as f:
    dataset = json.load(f)

results = run_eval(dataset)
```

**3. Wait for it to finish.** A full dataset does not come back instantly. Processing it can take 30 seconds or more, and that holds even when the model is Claude Haiku.

**4. Read the results.** Printing the list as indented JSON makes it readable:

```python
print(json.dumps(results, indent=2))
```

The printout is an array of objects, with one object for each test case execution. Inside each object are three things: the output that Claude produced, the original definition of the test case, and the score. Because the test case is stored beside the reply, each answer can be compared directly with the task that prompted it.